A company that sells scheduling software to veterinary clinics keeps a wiki page describing how Claude should act in each internal Slack channel. The page drifts from reality within weeks, because people change settings and forget to update it.

Anthropic's Terraform provider can replace that wiki page with files that are actually applied. Terraform manages systems from configuration files, and the provider's `anthropic_beta_claude_tag_*` resources call the Claude Tag API for you. With `anthropic_beta_claude_tag_slack_channel` and `anthropic_beta_claude_tag_slack_workspace`, the team declares the settings of a channel or workspace, or imports settings that are already stored.

Eligibility comes first. The Claude Tag API is in beta, with the beta header `experimental-claude-tag-2026-10-21`, and only Claude Enterprise organizations can use it.